**Q: I've built multi-model pipelines before. In the Claude Managed Agents advisor strategy, as Shahboz Ibragimov uses it, what does the advisor see and what does it return?**

The advisor reads what the working agent has done so far and sends back one of three things: a plan, a correction or a stop signal. Ibragimov, a business development representative on Anthropic's Japan team, described this on October 16, 2026 for Henji, his agent that drafts replies to customer emails. Henji ran on Sonnet, the smaller model, and consulted Opus, the larger model, as its advisor when it reached a decision it couldn't make on its own. After the advice comes back, Henji finishes the draft for Ibragimov's review.